Looking for one Rust object to listen to an agent and a second one to talk to it, the developer of a real-estate listing tool finds only half of each. The tool has a Claude Managed Agents session (beta) that writes property descriptions.

A single handle does both jobs. `client.beta().sessions().events()` returns it: `.stream(&session.id)` opens the session's event stream, and `.send(...)` posts events to the session. The builder's `.events(...)` method takes a list, so even one event goes in square brackets. A small closure saves repeating the builder:

```rust
use anthropic::types::beta::sessions::events::{
    BetaManagedAgentsEventParams as UserEvent, EventSendParams,
};

let events = client.beta().sessions().events();
let send = |event: UserEvent| {
    events.send(EventSendParams::builder().session_id(&session.id).events([event]).build())
};

let mut stream = events.stream(&session.id).await?;
send(UserEvent::user_message("Describe the loft on Canal Street")).await?;
```

The stream opens first because it delivers only later events. Methods under `client.beta()` add their beta header themselves.